A paralegal named Tomás supports a hospital group's legal department. His supervising attorney ran the tool that drafts emails asking outside firms for case updates, and she noticed that one dispute got no email. She asks him to find out why.

The department uses the `litigation-legal` plugin from Anthropic's claude-for-legal repository. Each run of `/litigation-legal:oc-status` writes to a folder dated by day, laid out like this:

```
oc-status/
└── [YYYY-MM-DD]/
    ├── _summary.md
    ├── [slug-1].md
    ├── [slug-2].md
    └── ...
```

Every matter that was drafted gets one markdown email draft, named after its slug (the short name that identifies a matter). The file `_summary.md` records what ran, what was skipped and why. Tomás opens the folder carrying that day's date and reads `_summary.md` to find the reason that the dispute was skipped.